Looking for a switch that disables thinking on Claude Opus 5.5 leads nowhere, because the model's adaptive thinking is always on and can't be turned off. What a developer can change is how deeply the model thinks. A Claude API request that leaves this setting alone runs at `medium`, the default, and the setting in question is the effort parameter.